**Two generations of sandboxed code in the Claude API**

Claude's code execution tool runs code in a sandboxed container during an API conversation. Its versions fall into two generations: the legacy `code_execution_20250522`, and the current family that starts at `code_execution_20250825`. The generations differ in what Claude can do, how the request is made, and what the response contains.

| Aspect | `code_execution_20250522` | `code_execution_20250825` or later |
| --- | --- | --- |
| What runs | Python only | Bash commands and file operations |
| Beta header | `code-execution-2025-05-22` | Not needed |
| Result blocks | `code_execution_result` | `bash_code_execution_result`, `text_editor_code_execution_*_result` |

The first row describes a widening. Moving to the current family takes nothing away from Python users, because existing Python code execution keeps working exactly as it did, and a workflow built purely on Python needs no changes.

The second row simplifies the request. A beta header was part of using the legacy tool, while the current versions work without one.

The third row is the one that reaches into application code. After the move, the API stops sending the old Python execution blocks and reports Bash and file activity under the new types. A Bash result has this shape:

```json
{"type": "bash_code_execution_result", "stdout": "   A  B  C\n0  1  2  3\n1  4  5  6", "stderr": "", "return_code": 0, "content": []}
```

An application that inspects block types programmatically should have that logic reviewed, since a check for `code_execution_result` no longer finds a match.